**Patch release compared with the move to 0.20.0**

A patch release of self-hosted Claude Managed Agents differs from the installed version in the third number only. It contains no migration, meaning no change to the database schema. That removes the need for the backup and for the release-specific "From" changes, and on Kubernetes the servers may stay running. The upgrade to 0.20.0 from an earlier release is a different case: it applies a schema migration that can't be undone, and the server is unavailable during the switch, so a maintenance window has to be planned.